**Q: I heard k12-lesson-differentiation limits how many supports a math problem can have. So a vocabulary box at the top of the page uses up one of those slots, correct?**

It doesn't. The math reference of Anthropic's k12-lesson-differentiation skill caps embedded scaffolds at 1–2 per problem, and only embedded ones count toward that cap. Embedded means printed on every problem, such as an organizer, a sentence support or hint text. Header-level supports are exempt, and these include a vocabulary box or sentence supports placed at the top of the worksheet. Teacher-side supports are exempt too, such as manipulatives available on request or conferring prompts. A worksheet can therefore carry a vocabulary box in its header and still give a problem up to two embedded scaffolds.